At her laptop, an event planner named Mei saw a small card in her Claude chat showing that Claude was working on a venue's booking site. She needed to get into that page to log in, but she couldn't tell what to click.

The card belongs to Claude's cloud browser, a browser that runs on Anthropic's servers and is in beta, rolling out gradually on Pro, Max, and Ultra plans. On web and desktop, Mei opens it from that card by selecting the side panel icon, whose tooltip reads "Open browser in side panel." From there she selects "Take control," logs in, and selects "Hand back to Claude." Claude can see what she enters. Closing the panel also returns control to Claude, so if she doesn't want Claude to remain signed in as her, she signs out before closing it.